Lars coordinates training for a neuroscience institute and has to tell the director what ground a proposed AI course covers before staff time is approved. A title alone won't be enough.

The Claude Academy course AI Fluency for Scientists (beta) is divided into six sections, in this order:

1. Lay the groundwork
2. Give AI the context and goals it needs
3. Build good habits for working with AI
4. Learn to work agentically
5. Find the edge of Claude's evolving capabilities
6. Set benchmarks for the progress that matters to you

Lars can summarize the path this way: staff first plan their collaboration with AI and supply context, then build seven working habits, hand over whole workflows, probe how far AI can go today, and finish with a benchmark for judging new models.